**List Work Items only gives me 20 results. Can I raise that, and how high?**

Twenty is the default value of the optional `limit` query parameter, which caps how many work items a single response from the Claude API's beta List Work Items endpoint contains. Set it to any number from 1 through 1000. For example, to request the largest allowed batch:

```bash
curl "https://api.anthropic.com/v1/environments/$ENVIRONMENT_ID/work?limit=1000" \
    -H 'anthropic-version: 2026-10-21' \
    -H 'anthropic-beta: managed-agents-2026-04-01' \
    -H "Authorization: Bearer <environment key>"
```

The bearer token here is the environment key, since a Claude API key is rejected. When an environment holds more items than your `limit`, take the `next_page` cursor from the response and send it as the `page` parameter to continue.